**There seem to be two similar APIs for inspecting Claude's server tool calls in a transcript. Are they interchangeable?**

They return the same type, `ClaudeServerToolActivity`, but serve different purposes in Claude for Foundation Models (beta Swift package, OS 27 betas). `session.transcript.claudeServerToolActivities` lists every server tool call, such as a web search, across the whole conversation. `claudeServerToolActivity(for:)`, called on a `Transcript.Response` entry with one of its segments, tells you where in a response a call happened.

They diverge in one case. If the model also calls one of your client-side tools in the same turn, the server tool's result can land in a later response. The per-segment method then hands back the call with no `outcome`. Only the transcript-wide list matches that call with its result, so use it when you need results.